The operations dashboard for a vending-machine fleet counts every failed Claude call in a single total. Its Java team wants separate counters for network trouble and for problems that the API itself reports.

The Claude API Java SDK offers four broad classes in `com.anthropic.errors`. `SseException` catches an error event in a stream. `AnthropicServiceException` catches every error response and every stream error event. `AnthropicIoException` catches a connection failure, a client timeout, or a connection that drops in mid-stream. `AnthropicException` catches all of these.

```java
try {
    // Claude API call
} catch (SseException e) {
    // error event in a stream
} catch (AnthropicServiceException e) {
    // any error response
} catch (AnthropicIoException e) {
    // connection failure, timeout, or dropped stream
} catch (AnthropicException e) {
    // anything left
}
```

Since a class also catches its subclasses, the narrower classes go first.